# Why design literacy matters when AI writes the code

Claude Academy's course "AI Fluency for Builders" devotes Lesson 7 to user experience (UX). The lesson is titled "Discernment for user experience" and takes 15 minutes. It covers the UX principles that matter most when building with AI, explains why a vague request for a good-looking result yields nothing useful, and shows how to close the gap between the critique you would give a colleague and a description AI can execute.

The argument begins with speed. As AI makes implementation fast, the experience of using a product becomes the differentiator. For that reason the course treats design literacy as a core builder skill.

One consequence concerns how a builder gives instructions. "Make it look good" is a wish, not a spec. A builder who defines a function states precisely what it has to do, and the course asks for the same precision when the subject is the experience a user should have.

By the end of the lesson, a learner should be able to do three things:

1. **Specify.** Apply hierarchy, user flows, accessibility and feedback patterns when telling AI what to build.
2. **Critique.** Respond to AI-generated designs with feedback specific enough to act on.
3. **Decide.** Make intentional tradeoffs between speed, polish and user needs.

The three skills apply at different moments of a build. The first shapes the request, the second applies once AI has returned a design, and the third applies whenever speed, polish and user needs pull in different directions.